A fan writes to a sports jersey seller: the shirt is too small, she wants a larger one, and by the way the checkout page was slow. The seller's help desk assigns every ticket to exactly one team, so a reply with two categories would be unusable.

Anthropic's example ticket routing prompt is written for single-label classification. Directly after listing the valid intents (`Support, Feedback, Complaint`, `Order Tracking` and `Refund/Exchange`), it tells Claude:

```text
A request may have ONLY ONE applicable intent. Only include the intent that is most applicable to the request.
```

The first sentence limits the count to one, and the second says how to choose among candidates. A developer sending the jersey message through the Claude API keeps both sentences in the prompt. The fan's main need is the size swap, which corresponds to `Refund/Exchange`, while the checkout remark is secondary.